Server-sent events (SSE) are the channel through which Claude Managed Agents (beta) streams results to an application. The exchange begins when a user message is sent as an event to a session, the running agent instance. Claude then runs tools autonomously and streams back what it produces. The application can still act during the run: additional user events guide the agent, and an interrupt lets it change direction.